The alts-brief skill in Anthropic's Claude for Financial Advisors plugin treats an upcoming capital call as one that has not cleared. Such a call is never described as funded, and it is never subtracted from the cash balance in the brief, which remains the figure the platform returned. The comparison of upcoming calls against cash happens in one place only: the first flag of Step 4, "Cash needed for upcoming calls".